**Do Claude Tag routines always post a brand-new Slack message?**

*We stopped scheduling routines in busy Slack channels because every run landed as its own top-level post. I assume that's a fixed limitation.*

It was lifted in the Claude Code 2.1.269 release on September 11, 2026. That release improved Claude Tag scheduled routines in Slack channels so that a routine run can reply in an existing thread. Before the change, a run always posted a new top-level channel message, which is the behavior you ran into. The improvement made a thread reply possible for a run, so a top-level post is no longer the only place where a scheduled routine's output can go.